An app that relies only on a REST `join_url` is not the same thing as an app that embeds Zoom through the Meeting SDK for Web, and telling the two apart comes first in preflight. Wrapper platforms (Web, React Native, Electron) add a further need for runtime and bridge checks. Both points belong to step 1, "Confirm Integration Surface", of the Meeting SDK Web runbook in the partner-built Zoom plugin for Claude.